Verdicts in Inference hooks for Claude Enterprise are JSON objects returned by the organization's AI security server. This one allows a request:

```json
{"action": "allow"}
```

A deny verdict puts the user-facing reason in `deny_reason`. The blocked user reads that reason first and then the standing message set by administrators, which might say who to contact or where to request an exception. Where no standing message has been configured, a built-in default directing the user to the administrators appears in its place.